`defer_loading` is the marker Anthropic recommends for rarely used tools on Claude Platform. The Claude Messages API assembles the prompt in a fixed order with tool definitions rendered at the top, so any change to a tool definition, including reordering, breaks the prompt cache. The advice is to declare all tools up front and mark the seldom-needed ones with:

```
defer_loading
```

Those tools stay out of the cached prefix and are appended to the conversation only when Claude looks them up with tool search, so the cache is preserved.